**Q: MCP Inspector is UI-only, so it's no use in CI, right?**

No, the MCP Inspector also has a command-line mode, enabled with `--cli`. The `build-mcp-server` skill in the mcp-server-dev plugin uses it for scripted checks such as CI and smoke tests. Against a streamable-HTTP server running locally on port 3000, the first command below lists the tools and the second calls one:

```bash
npx @modelcontextprotocol/inspector --cli http://localhost:3000/mcp \
  --transport http --method tools/list

npx @modelcontextprotocol/inspector --cli http://localhost:3000/mcp \
  --transport http --method tools/call --tool-name search_items --tool-arg query=test
```

`--method` chooses the operation, `--tool-name` names the tool and `--tool-arg` supplies an argument. Here `search_items` is the example tool from the skill's scaffold, called with `query` set to `test`.